**`content` after a refusal: empty or incomplete**

`content` holds nothing worth keeping when a Claude API response ends with `stop_reason: "refusal"`. If the refusal arrives before any output, `content` is empty. If it arrives partway through, `content` has the blocks produced so far, which are incomplete and should be discarded. Both kinds of refused request count against rate limits. For streamed responses, `stop_reason` and `stop_details` are found in the `delta` of the `message_delta` event, read here in Python from that event's parsed JSON:

```python
refused = event["delta"]["stop_reason"] == "refusal"
```